**Why `cat test.txt` finds the file two calls later**

Three separate requests arrive from Claude through the bash tool (`bash_20250124`, Claude API): `cd /tmp`, then `echo 'Hello' > test.txt`, then `cat test.txt`. The last one uses a relative path, so it depends on the directory change made by the first. An environment variable set in an early call has the same need to outlast that call. Since the application, not the API, runs these commands, the application must hold one bash process open for all of them. That arrangement is the persistent bash session.